An agent in Claude Managed Agents (beta) is a persistent resource. It carries settings such as a name, a model, a system prompt and tools, and it keeps existing after the call that created it. Create it one time, keep its ID, and pass that ID whenever a session needs it. In the C# SDK the ID goes in the session's `Agent` field:

```csharp
var session = await client.Beta.Sessions.Create(new()
{
    Agent = agent.ID,
    EnvironmentID = environment.ID,
});
```